**Silly question from a beginner: if an upgraded Claude model is cheaper per task, that means it uses fewer tokens, doesn't it?**

Not necessarily. Cost depends on both the number of tokens and the price of each one, and some savings in Anthropic's upgrade measurements on the SWE-bench Pro coding benchmark came from price. Claude Sonnet 5 used extra tokens per task compared with Claude Sonnet 4.6. Its lower per-token price more than offset them, so it still saved money. The frontier tier gained through price too: most of Claude Fable 5.1's saving was its lower price for cache reads, the prompt tokens served from the prompt cache. To judge an upgrade, compare cost per completed task rather than token counts alone.